The iManage Work Connector for MCP links governed iManage content to Claude. Its iManage Work listing in the Claude marketplace makes two claims about how it does so. First, custom integrations are replaced by one open protocol, MCP. Second, documents are kept in iManage, and neither bulk exports nor replication is required.